**Q: Email-agent demo, claude-agent-sdk-demos repo. What failure modes do actions cover, and how are they reported?**

The v2 actions design in anthropics/claude-agent-sdk-demos covers three. An action is a one-click chat button built from a TypeScript template, which exports a `config` and an async `handler`. Execution can fail because the requested template doesn't exist, because parameters are missing or invalid, or because the handler throws an error while running.

All three are reported in the same shape: a returned result object with `success: false` and a `message` that explains the problem. The messages differ by case. A bad template produces `Template "..." not found` followed by the available template IDs, a parameter problem produces `Invalid parameters: ...`, and a handler error produces `Action failed: ...`.